"What's new in Claude Sonnet 5.6" is a Claude Platform documentation page that describes how Claude Sonnet 5.6 differs from Claude Sonnet 5.5. Its URL is https://platform.claude.com/docs/en/models/sonnet-5-6/whats-new-sonnet-5-6. The baseline for the comparison is Claude Sonnet 5.5. For code that starts from another model, such as Claude Sonnet 4.6 or Claude Haiku 4.5, the Claude Sonnet 5.6 migration guide supplies a checklist for each starting model.